Threads on the Claude API do not last indefinitely, and that limits where they help. A message thread lets calls after a conversation's first send only their new messages, and it suits workloads whose gaps between calls are shorter than the thread's lifetime. The gap covers everything between two calls, so time spent running tools and time the user spends pausing both count toward it.